A release coordinator ends a planning discussion in a Slack thread with three unrelated jobs for Claude: release notes, a dependency check and a customer email. She is about to copy each one by hand into a separate channel message.

Claude Tag, which is Claude working in Slack, offers two ways to branch out from inside an existing thread. To start several independent tasks, she asks Claude to open a thread for each:

```text
@Claude open a thread for each of these: release notes, dependency check, customer email.
```

The second way serves a different need. To continue the current discussion in a fresh thread, she runs:

```text
!fork
```

Her three jobs are independent, so the first way fits. `!fork` fits when the planning conversation itself should carry on in a new thread.